Reconnecting an MCP server restores tools that went missing from a self-hosted Claude Managed Agents session, which carries on without the tools of any MCP server that it can't reach. Work through three steps in order:

1. Correct the connection or authentication failure.
2. Send the session a message, because your server retries most failed connections on each turn.
3. Start a new session if the tools still haven't appeared, because some failures never get a retry.